Wei is a contractor setting up Claude Code at a client's office. The client handed him a command that prints a fresh key for their LLM gateway, the proxy between Claude Code and the model provider. Nobody available that afternoon knows where in a request the gateway looks for the key, and Wei expects to lose an hour guessing.

He doesn't have to find out. When he references the command from the `apiKeyHelper` key in his settings file, Claude Code sends the helper's value in both the `Authorization` header and the `x-api-key` header. The credential therefore works whichever of the two the gateway reads.

```json
{
  "apiKeyHelper": "~/bin/get-gateway-key.sh"
}
```

That entry goes in `~/.claude/settings.json`. The script it points to must be executable and must print nothing but the credential.